**Anatomy of a client assertion in Claude Platform OAuth**

A client assertion is a signed JWT that proves an OAuth app's identity to `auth.claude.com`. Claude Platform OAuth (beta) follows a variation of the `private_key_jwt` method from RFC 7523. The variation lies in who signs: the app's identity provider issues and signs the token, and the app only presents it. `auth.claude.com` then validates it against the keys registered for that issuer and against the app's settings.

A payload carries five required claims:

```json
{
  "iss": "https://idp.example.com",
  "sub": "workload:prod:claude-integration-backend",
  "aud": "https://auth.claude.com",
  "iat": 1791230000,
  "exp": 1791230300
}
```

`iss` is the identity provider's issuer URL, written exactly as it was registered through Workload Identity Federation. `sub` identifies the back end; when the app's settings define a subject pattern, this value has to match it. `iat` records when the provider issued the JWT. `exp` may fall no later than the issuer's maximum lifetime after `iat`, which is 1 hour by default. The payload above lives for 300 seconds, well inside that default.

`aud` holds a single audience, taken from **Expected audience** on the app's **Client authentication** tab. The value shown is an example, so each app uses its own setting. Neither the client ID nor the full URL of the endpoint being called belongs here.

The header links the token to a public key. Its `kid` (key ID) must name a key in the issuer's JWKS, the JSON Web Key Set. When that key declares an `alg`, the assertion must have been signed with that same algorithm. The set has a rule of its own: each signing key needs a `kid`, and one key lacking it renders the entire set unusable.